**Checklist: getting equipment manuals ready for Claude's PDF support**

A maintenance team collects PDF manuals from many suppliers and sends them to `claude-opus-5-6` through the Claude Messages API. The reasoning behind most of the checks is how the API handles a PDF: it turns every page into an image, extracts the page's text, and passes the text along with the image. Each page image is fitted within the Standard resolution tier's limits and takes at most 1,568 visual tokens, whichever Claude model receives it.

Check the file first.

1. Look for sideways or upside-down pages and rotate them to their upright orientation.
2. Confirm that the text is clear and legible, and request a better copy when it is not.
3. Use standard fonts wherever the team produces the PDF itself.
4. Split a large manual into chunks when needed. Dense PDFs can fill the context window before the page limit is reached. That limit is 600 pages per request, or 100 when the request's context window is under 1M tokens.
5. Make sure the file has no password or encryption, because only standard PDFs are accepted.

Check the request next.

6. Put the `document` content block, which holds the PDF, ahead of the text block that holds the question.
7. Cite pages by their logical page numbers, meaning the numbers that a PDF viewer displays. If the viewer shows the torque table on page 14, the prompt should say "page 14".

A request that passes these checks contains the manual first, followed by a question such as "List the torque values in the table on page 14."